**Letting one website reach your computer or network from Claude**

A user who wants a particular website to reach an app on their computer, or a device on their network, can now grant that permission while browsing inside Claude. The permission is given site by site, so it is tied to the specific site in question. The feature that provides this is the per-site local network setting in the browser built into Claude Desktop.